**My token has `org:admin`, so surely it can create a federation rule with any scope through the API?**

It cannot. When you call Anthropic's Admin API with OAuth authentication, you can create or modify a Workload Identity Federation rule only if its `oauth_scope` is one of two values: `workspace:developer` or `workspace:inference`. A federation rule is the resource that lets an issuer's JWTs mint tokens for a service account.

Any other scope is handled in the Claude Console. That includes `org:admin` and `workspace:manage_tunnels`, and it covers edits to existing rules as well as new ones. An Admin API key is no way around the limit, because the federation endpoints do not accept those keys. Automate the workspace developer and inference rules, and manage the rest in the Console.